You need an unused key name, the name of your Premium vault, and your lowercase Anthropic organization ID to create a 256-bit AES key for Claude's customer-managed encryption keys (CMEK) in Azure Key Vault. The key name has to be unused because a name already in the vault gives the existing key a new version. The result is tagged with your organization and restricted to wrap and unwrap operations. All of this happens in one call to `az keyvault key create`:

```bash
az keyvault key create \
  --vault-name <your-vault-name> \
  --name <your-key-name> \
  --kty oct-HSM --size 256 \
  --ops wrapKey unwrapKey \
  --tags anthropic-org-<ORGANIZATION_UUID>=true
```